# How to audit what Claude Tag has done and what it remembers

Claude Tag, in beta on Team and Enterprise plans, lets a team tag @Claude in Slack and have it carry out tasks. It can also schedule work and follow up without being asked again, so a review covers four places.

1. **Open the organization-wide record.** Go to **Organization settings > Claude Tag > Activity**. The list includes each scheduled and one-time task in the organization, plus all network calls made using Agent Identity. You must be an Owner to open this page.

2. **Trace an action in the tool where it took place.** In Slack, Claude's posts come from the Claude app. For code, the author shown on commits and pull requests is the Claude GitHub App, and a link leads back to the Slack thread that started the work. Follow that link to read the request behind a change.

3. **Ask about standing work in a channel.** Post this message in any channel where Claude Tag works:

   ```
   @Claude what triggers do you have set up here?
   ```

   The question lets you see the standing work in that channel and turn off what you no longer want.

4. **Inspect the memory.** Claude Tag stores context at two scopes, per channel and per workspace. Owners can view that memory, edit it and delete it, so an outdated or wrong entry can be corrected or removed.

Steps 1 and 4 are Owner tasks. Steps 2 and 3 take place in Slack and GitHub rather than in the organization settings.